**Where do Cowork's `tool_decision` events say which MCP server and tool were involved? Mine don't seem to say at all.**

Those names live in `tool_parameters`. In Cowork's OpenTelemetry export (Team and Enterprise plans), this attribute is a JSON string of tool-specific parameters, and for MCP tools it includes `mcp_server_name` and `mcp_tool_name`. Since it's a string, parse it as JSON to read those keys.

If you can't find it, check your content capture settings, which decide what content events carry beyond metadata. When content capture doesn't include the `toolDetails` category, `tool_parameters` can be absent, and the server and tool names go missing with it. Content capture is configured under **Organization settings > Data and privacy**, in **Monitoring**.